Distributional convergence is the cause that Anthropic gives for generic AI-generated frontends in "Improving frontend design through Skills" (November 12, 2025). During sampling, models predict tokens based on statistical patterns in their training data. Web training data is dominated by safe design choices, meaning those that work universally and offend no one. Anthropic says that without direction, Claude samples from this high-probability center.